# Troubleshooting: Claude for Government asks you to sign in again

**Symptom.** A browser tab or a Claude application that was signed in to Claude for Government now prompts for a new sign-in. Its session, the record created when you signed in, has ended. Causes to check include the following.

**You were inactive.** Sessions expire after a period without activity, and the tab or application then asks you to sign in. Your agency or organization can change that period with the **Session idle timeout** setting.

**Thirty days passed in Claude Desktop.** When neither the idle timeout nor a maximum session length set by your agency or organization ends the session earlier, Claude Desktop asks for a fresh sign-in 30 days after your last sign-in to it on that computer.

**A newer sign-in went over a limit.** Each Claude application, such as Claude Desktop, allows up to six active sessions, and browser sessions are capped at three in total. A sign-in that exceeds one of these limits causes Claude for Government to end your session of the same kind that expires soonest.

**You ended it yourself.** Signing a session out from the **Sessions** tab in the web portal ends that session. The **Sign out** button in the page footer ends the session you are currently using.

**An administrator or your agency acted.** An administrator can sign you out everywhere, which ends all of your sessions. If your agency moves you to another organization, the sessions you already have end. Deactivation of your account or your organization by an administrator invalidates every session immediately.